A production planner at a metal fabrication shop has work orders in one export, sales orders in another and lot records in a third, and the totals never agree. IT has given her no live access to any system, only a folder of nightly files.

Anthropic's Claude for Manufacturing plugin covers this with its `data-consolidate` skill, which responds to requests such as "why don't these numbers match?" It reads the export folder plus any connected systems and joins the data on identifiers the plant already uses: part number, production work order, sales order, lot, asset and supplier. She gets back one workbook and a report that names every record that did not match, along with what to do about each. The skill needs no connector, because the plugin treats scheduled exports as the designed path, not a fallback.